**Getting a complete set of outputs after a turn**

To end up with all of an agent's files from a self-hosted Claude Managed Agents server, a client does two checks before it downloads anything. It first lets the server finish copying the turn's outputs, then looks for outputs that failed to be stored, and only then lists and downloads the files. The first check relies on the preview event `session.files_synced` and the second on `session.error` events. Each request carries both `self-hosted-files-2026-12-09` and `managed-agents-2026-04-01` as betas.